**Q: I enabled citations on a document and assumed Claude would still hand back a plain block of text like before. Why does the response look different now?**

That change is expected. Once you set `"citations": { "enabled": True }` on a document block, Claude's response is more complex than simple text: it comes back as structured content that carries citation information. Citations are the records of where in your document Claude found the material it used. For a PDF, each one includes the quoted text, the document's index and title, and the start and end page numbers. Code that treated the reply as simple text needs to read this structure, and the citation data in it is what you use to show sources to your users.